Small business owners and their workers take voice surveys as part of a national program called the Good Jobs Community of Practice. The program belongs to the community lender Pacific Community Ventures, which tested several AI providers on its transcripts and then switched entirely to Claude. Claude Opus, called through the API, is the model behind the survey tool, which is named AIKKA.